**A morning sync across email, calendar and chat**

Catching missed todos is the purpose of what the README of Anthropic's productivity plugin calls a morning sync. In its example, Claude flags a budget proposal review that is due the next day and still open. It also suggests adding Jamie Park, a Design Lead newly mentioned in 3 threads, to memory. Both results come from a deep scan of email, calendar and chat that flags overlooked todos and proposes new memories, run with this command:

```
/update --comprehensive
```